Claude Tag doesn't answer payer-rules questions alone at Medallion, a company that automates provider credentialing, licensing, and payer enrollment. In-house experts provide oversight and corrections to what it says. Every exchange also happens in a Slack channel that anyone at the company can audit. Anthropic reported this setup for Claude Tag, its beta product that brings Claude into Slack as a teammate, in an article dated September 14, 2026.